**Giving a Skill an existing file to process**

Sometimes an Agent Skill should operate on a file you already have, for example a spreadsheet for the Anthropic `xlsx` Skill, instead of creating a document from nothing. In the Claude API, where Skills run through the code execution tool, providing such input begins by uploading the file with the Files API. The Messages request that uses the Skill must then refer to that upload, and the way to do so is a container upload block.